Writing her first handler for a Claude Code mod, a physics graduate student named Hana gets stuck on the function signature. She wants to print the name of each tool that Claude reaches for, but can't tell where the tool name comes from or how to print to the transcript.

In a Claude Code mod, a hook (a function registered with `on` that runs when a named event happens) is handed three arguments, in this order: `$`, the mods API; `e`, the event; and `next`, the next handler. Hana's hook uses all three:

```javascript
on('tool.call', async ($, e, next) => {
  $.ui.log('Claude is about to use ' + e.tool)
  return next(e)
})
```

The tool's name is on the event as `e.tool`, logging comes from the mods API as `$.ui.log`, and `next(e)` hands the event onward.